**Q: We're enabling Enterprise Frontier Safeguards on a Claude workspace that's been live for a while. Will the older data get moved into our own storage?**

No. Enterprise Frontier Safeguards (EFS) is not retroactive. EFS is the beta Zero Data Retention offering that writes Sealed Safety Data to storage your organization owns, and it applies only from the time your configuration takes effect.

Traffic sent before that point is not covered. Any data written earlier stays in the place it was originally written, and it remains there until it expires. When you work out which requests fall under EFS, the dividing line is the moment the setup takes effect.